"Meets the target" needs a definition before speed changes to a Claude workload are compared on an eval. One example is a point estimate below the target in every pass, where a pass runs the setups under test over the same tasks. The wait being shortened has to be named too, along with its percentile. A limit on a second wait that the user watches is recorded and judged by the test used for the quality bar. Together these make up the first decision rule of a measured latency search.